**Shorter answers and no plan up front**

*Two things I've noticed with Claude Opus 5.6: replies are briefer than 5.5's, and my coding agent dives into tools without explaining itself. Is there a fix, or do I go back?*

Prompting handles both. Claude Opus 5.6 writes more concisely than Claude Opus 5.5, and in rare cases it's too terse for detailed work such as legal review. For that kind of work, ask for full detail.

In agentic coding, Claude Opus 5.6 might start calling tools before it says what it plans to do. If your users need the plan first, ask for progress updates. Introduce either instruction in new conversations, which avoids editing earlier turns, something that Claude Opus 5.6 rejects with an error by default when thinking blocks are sent back.